Two kinds of repair estimate lines get dropped first in the desk_agent eval's invented Acme Insurance manual: catalogue lines in an area the appraiser did not confirm (EXCL-04), and later repeats of a catalogue number already on the claim. The area is read exactly as printed in the Appendix A parts catalogue, whatever LH or RH marking the part name carries. Refinish, paint and materials, sublet and aftermarket lines lack a catalogue number, so the area check never removes them. No billed figure stands without re-pricing against Appendix A. This is step 9.4, adjusted repair cost, in Anthropic's claude-cookbooks.